Debug-level logging, enabled with `logLevel: "debug"`, covers the HTTP exchanges of the Anthropic TypeScript SDK. Requests and responses are logged with their headers and with most of their bodies. Redaction is limited: the SDK masks some authentication-related headers, `x-api-key` and `authorization` among them, while sensitive data carried in a request body or a response body might remain visible.

```typescript
const client = new Anthropic({
  logLevel: "debug"
});
```